The update operation for Claude Tag Bundle repositories, part of the Claude Tag API (beta, Claude Enterprise only), works by replacement. A Bundle has a write access list, `repositories`, and a read-only list, `read_only_repositories`. Each list included in the request is replaced, and a list you omit is kept. Every repository missing from a list you send is removed, even one that someone added in claude.ai after you read the list.